Lucía, a mobile developer, runs into odd behavior in Claude Code and wants to report it. She remembers Claude writing up such reports for her to review, so she waits for a draft card to appear. None does.

Claude-drafted feedback was removed from Claude Code on December 7, 2026. The removal also took away the SendFeedback tool, the draft cards, and the `/feedback` queue where drafts waited. Claude no longer prepares the report through that feature.

The `/feedback` command itself is still the way to send feedback. Lucía types it at the Claude Code prompt and writes the report herself:

```text
/feedback
```